After seeing a TypeScript sample in which the tool runner condenses long chats, a PHP developer searches the PHP SDK for the same switch. The product is a hotel-booking back office whose agent handles long group reservations, and the search turns up nothing.

The sample used `compaction_control`, the deprecated option for client-side compaction, which swaps a conversation's history for a summary written by Claude. Anthropic's PHP SDK ships a tool runner without support for that option. The C#, Go and Java SDKs are in the same position: each has a tool runner, and none accepts client-side `compaction_control`.

For all four languages, the answer is server-side compaction at a token threshold. It runs on Anthropic's servers and works with these tool runners. The booking agent enables it by passing the `compact_20260112` edit in the `context_management` parameter of its request.